**Finding the owners of a Claude Enterprise organization**

Listing the owners of a Claude Enterprise organization means filtering on `owner` and `primary_owner`, two of the five role values that this organization type allows; the other three are `membership_admin`, `managed` and `user`. Console and API organizations have their own list of values. The filter that takes them is `roles[]` on the Claude API's beta List Users endpoint, `GET /v1/organizations/users`.

```bash
curl -g "https://api.anthropic.com/v1/organizations/users?roles[]=owner&roles[]=primary_owner" \
    -H "Authorization: Bearer $ANTHROPIC_API_KEY"
```